# A first Claude request on Amazon Bedrock in PHP, Ruby and Rust

Amazon Bedrock serves Claude through its `bedrock-runtime` endpoint, and Anthropic's SDKs have Bedrock clients for it. The three programs below send the same greeting to Claude Opus 4.6 (`global.anthropic.claude-opus-4-6-v1`). They differ in how the client is built and how the reply is read.

PHP hands AWS credentials to a factory method as named arguments. The session token goes in `securityToken`.

```php
<?php

use Anthropic\Bedrock;

$client = Bedrock\Client::withCredentials(
    accessKeyId: getenv('AWS_ACCESS_KEY_ID'),
    secretAccessKey: getenv('AWS_SECRET_ACCESS_KEY'),
    region: 'us-west-2',
    securityToken: getenv('AWS_SESSION_TOKEN'),
);

$message = $client->messages->create(
    maxTokens: 256,
    messages: [['role' => 'user', 'content' => 'Hello, world']],
    model: 'global.anthropic.claude-opus-4-6-v1',
);
echo $message->content[0]->text;
```

Ruby constructs `Anthropic::BedrockClient` with no arguments and takes the text from the first content block.

```ruby
require "anthropic"

client = Anthropic::BedrockClient.new
message = client.messages.create(
  model: "global.anthropic.claude-opus-4-6-v1",
  max_tokens: 256,
  messages: [{role: "user", content: "Hello, world"}]
)
puts message.content.first.text
```

Rust uses a builder from `anthropic::platforms::bedrock`. Its `from_env()` draws on the default AWS credential providers, such as `~/.aws/credentials` or the `AWS_ACCESS_KEY_ID` and `AWS_SECRET_ACCESS_KEY` variables. Models numbered 4.6 or lower need the `anthropic-version` header set to `bedrock-2023-05-31` on the builder.

```rust
use anthropic::{
    platforms::bedrock,
    types::messages::{MessageCreateParams, MessageParam},
};

#[tokio::main]
async fn main() -> anthropic::Result<()> {
    let client = bedrock::ClientBuilder::from_env()
        .region("us-west-2")
        .default_header("anthropic-version", "bedrock-2023-05-31")
        .build()?;

    let params = MessageCreateParams::builder()
        .model("global.anthropic.claude-opus-4-6-v1")
        .max_tokens(256)
        .messages([MessageParam::user("Hello, world")])
        .build();
    let message = client.messages().create(params).await?;
    println!("{}", message.text());
    Ok(())
}
```

API version matters for this model in every language. The latest SDK sends version `2026-10-21` by default, which models numbered 4.6 or lower don't support on Bedrock, and such requests can return a 400 error. For these models, use the last major SDK version before `2026-10-21` and pin it.